**A colleague told me AI sometimes invents book titles. Is there a quick way to see whether that happens with my subject?**

Your colleague is describing hallucination, one of the current limitations of generative AI. Claude Academy's AI Fluency for K-12 Educators course has a simple test for it in the "Testing the edges" exercise. Pick a topic you know very well and ask Claude for 2–3 specific resources for teaching it, such as a book, a video or a curriculum. Then spot-check at least one of them and confirm that it really exists. Generative AI can sound confident when it is wrong, so the check has to be done rather than inferred from how convincing the list looks.